The Zoom plugin's Probe SDK reference map has a "Key Enums/Constants" list for the Zoom Probe SDK. The plugin is a partner-built Claude plugin for Zoom integrations in the GitHub repository anthropics/knowledge-work-plugins, and the map belongs to its probe-sdk skill. The enums and constants it names are these:

```
RENDERER_TYPE
NETWORK_QUALITY_LEVEL
BANDWIDTH_QUALITY_LEVEL
PROTOCOL_TYPE
ERR_CODE
SUPPORTED_FEATURE_INDEX
BASIC_INFO_ATTR_INDEX
```